**Q: Fewer support tickets counts as a slow-moving metric in write-spec, correct?**

Correct. Support ticket reduction is one of five lagging indicators in the `write-spec` skill of Anthropic's product-management plugin. The skill defines lagging indicators as metrics that take weeks to months to develop, in contrast to leading indicators, which change within days to weeks of launch. The other four are retention impact (whether the feature improves user retention), revenue impact (whether it drives upgrades, expansion or new revenue), NPS or satisfaction change (whether it improves how users feel about the product) and competitive win rate (whether it helps win more deals).